**Choosing header values for a saved request**

Dmitri, a QA tester at a travel booking startup, is saving a reusable request in his API testing tool. It should fetch the record of one execution of the team's deployed agent. He has the URL and credentials, but the version and beta header fields are still blank.

The call is Get Deployment Run, a beta endpoint of the Claude API for Managed Agents, at `GET /v1/deployment_runs/{deployment_run_id}`. Anthropic's example requests send these two values:

```
anthropic-version: 2026-10-21
anthropic-beta: managed-agents-2026-04-01
```

The same pair appears in the examples for the Claude API, Claude Platform on AWS and Google Cloud (Anthropic managed), so Dmitri can store it once and reuse it. Both headers are listed as optional for the endpoint, yet every example includes them. The dates differ, so he takes care to put each value under the right header name.